After a long stoppage, a plant controller asks what the lost hours cost in money. He half expects a typical figure for his industry.

The breakdown-diagnosis skill in Anthropic's Claude for Manufacturing plugin never reaches for an industry figure. When asked, it resolves the downtime cost per hour in order: `MFG_DOWNTIME_COST_PER_HOUR` if set, then a confirmed rate in the plant profile, then a placeholder in that profile, labelled as one. It multiplies the hours by that rate and shows the result as an internal figure with its source. If neither the variable nor the profile holds a rate, it reports minutes and hours, names the rate and both ways to set it, and stops. The controller gets either a cost traced to a rate in his plant's own setup or the downtime alone, with the two ways to supply the number.